Amass Connector, a life sciences listing in the Claude marketplace, lets Claude search and reason across 60M+ life science records, according to its listing. Those records are cross-linked and cover peer-reviewed publications, conferences, clinical trials, drugs, genes, regulatory approvals and patents. The listing states that all of this material is reachable from a single connector.